# Walkthrough: final edits come before the archive call

A hackathon has ended, and its demo agent on Claude Managed Agents (beta, header `managed-agents-2026-04-01`) should accept no new sessions. A few judges still have sessions open. Archiving fits this case, but it makes the agent read-only for good, so any last edits must come first.

**Label the agent.** Metadata is merged key by key, so this Python call adds `status` and leaves every other key as it is:

```python
client.beta.agents.update(agent.id, metadata={"status": "demo-finished"})
```

**Remove what is out of date.** Omitting a key never deletes it. Deletion takes a null value, which is `None` in Python:

```python
cleared_agent = client.beta.agents.update(
    agent.id,
    description=None,
    metadata={"team": None},
    multiagent={"type": "multiagent_20261001", "workflows": None},
)
```

The first `None` clears the description and the second deletes the `team` key, while `status` is preserved. The third removes nothing. It resets `workflows` to its default, which turns dynamic workflows on, so leave out the `multiagent` line unless you want that result.

**Archive.**

```python
archived = client.beta.agents.archive(agent.id)

print(f"Archived at: {archived.archived_at.isoformat()}")
```

The judges' sessions continue to run, and new sessions can no longer reference the agent. There is no way to undo the archive, and later updates are rejected. The timestamp field is `archived_at` in Python, `archivedAt` in Java and PHP, and `ArchivedAt` in C# and Go.